**How to find out and correct what Claude remembers about you**

Claude's memory is the set of notes that Claude takes on what you tell it and carries into later chats. It costs you no effort and fills in while you work. Claude picks what goes in, however, so you need to read it from time to time. These steps make up one such review.

**1. Ask Claude in a chat.** Send this prompt:

```
What do you know about me that I didn't tell you in this conversation? List everything. For each item, tell me where it comes from: your memory, my standing instructions, or somewhere else. If your memory is turned off, tell me that.
```

The prompt asks for three things: a full list of what Claude knows from outside the current conversation, an origin for each item, and a statement if memory is turned off. Asking for the origin separates items in memory from items that come from your standing instructions or from elsewhere.

**2. Read the memory yourself.** Open Settings and find the memory section, where you can read what is stored. If you can't locate it, ask Claude where it is.

**3. Correct what is wrong.** The same place in Settings lets you edit the contents.

Steps 2 and 3 don't apply if memory is off for you. That can be the case for an individual user, and it can also happen because your institution has turned memory off.